A construction project manager named Dmitri is tired of explaining his job from scratch whenever he asks an assistant for help. He wants something that keeps a lasting picture of his work, and before installing anything he wants to know what parts it is made of.

The Productivity plugin in the Claude marketplace gives Claude a persistent understanding of the user's work through three components. The first is task management, built on a markdown task list that Claude reads, writes and executes against. The second is workplace memory, a two-tier system that teaches Claude the user's shorthand. The third is a visual dashboard. Dmitri does not have to set these up one by one, because the plugin's `/start` command initializes tasks, memory and the visual dashboard.